Five functions deep in a theater's seating assistant, a parameter named `secret` is still being handed down from the entry point so that one helper can create a Claude client. The plumbing clutters every signature in the Python codebase.

The Anthropic Python SDK makes the parameter unnecessary when the key is in the environment. The `api_key` argument of `Anthropic` defaults to the value of the `ANTHROPIC_API_KEY` environment variable, so it can be omitted. With that variable set, these two constructors use the same key:

```python
import os
from anthropic import Anthropic

client = Anthropic(api_key=os.environ.get("ANTHROPIC_API_KEY"))

client = Anthropic()
```

The helper can call `Anthropic()` on its own and go straight to `client.messages.create(...)` with a model such as `claude-opus-5-6`.